**I'm new to all this and want Claude Code to talk to my Asana. What do I have to set up on Asana's side before anything else?**

You start by creating an OAuth app in Asana, and you only do it once. That app supplies the credentials Claude Code uses to connect to Asana's V2 MCP server. The `/asana-setup` command from the Asana plugin gives these steps:

1. Open the Asana developer console at https://app.asana.com/0/my-apps.
2. Create a new app.
3. Under **OAuth**, add this exact **Redirect URL**:

```
http://localhost:8080/callback
```

4. Copy the **Client ID** and **Client Secret**.

Both values are needed in the next step, where you add the server to Claude Code with `claude mcp add`.